**Slurm cluster, connected to Claude Science via remote control. How do I get GPUs, and can I use my own batch scripts across several nodes?**

For large jobs or GPUs, ask Claude to submit a Slurm job.

Using several nodes or your own Slurm scripts takes an extra permission: you allow Claude to submit the job as you. That job runs outside the sandbox, which is the protection that normally limits which files and sites code can reach on a machine connected with remote control. Review what is being submitted with that in mind before you allow it.